A contractor named Tomasz is writing a note-taking bot for a sales team. The bot needs the meeting's sound and its written transcript together, and he wonders how one number can ask for both.

In Zoom RTMS, which delivers meeting media from a server to a client, the `MEDIA_DATA_TYPE` values are bit flags that are combined with bitwise OR. Audio is 1, video is 2 and transcript is 8. The RTMS data types reference in the Zoom plugin for Claude (anthropics/knowledge-work-plugins) lists three common combinations:

```
1 | 8 = 9    Audio + Transcript
1 | 2 = 3    Audio + Video
32           All media
```

Tomasz's bot uses `9`. If the team later wanted every kind of media, he would not need to OR the flags together, because all media is requested with the single value `32`, the `ALL` flag.